After an acquisition, one developer maintains upload screening for two elevator companies, each with its own Claude Enterprise organization. One uses zero data retention, and the other uses customer-managed keys. She has started writing a separate code path for each.

A single path is enough. Her server handles file checks, the beta Inference hooks feature that sends the details of a claude.ai upload to an organization's AI security server, which allows or denies it before it's stored or reaches Claude. Zero data retention and customer-managed keys don't change how file checks work, so the steps and the coverage are the same in both organizations.

Differences can come from elsewhere. Each organization has its own settings, such as **Send file content** and the size limit, and some organizations can't use file checks at all, for example those on a HIPAA-ready Enterprise plan.